To summarize how a Discord community's communication has turned out and get suggestions for editorial improvements, Automations.app offers a skill that deals in authorized, aggregate outcomes. Profiling members and private scraping are both excluded from what it does. This skill, one of 15 instruction-only skills in the Claude marketplace plugin Discord Messages Skills by Automations.app, is `discord-community-reporting`.